A technical writer named Tomás is preparing an internal inventory of his team's Claude Managed Agents setup. He has to describe how the skills attached to an agent are grouped when Terraform reads that agent.

In the Anthropic Terraform provider, a public beta release, the `anthropic_beta_agent` data source retrieves one Managed Agents agent. Its `skills` attribute is a read-only Attributes List, and the nested schema for that list has two variants: `anthropic` and `custom`.

```
skills
  anthropic  (Attributes)
  custom     (Attributes)
```

Tomás therefore gives his inventory two categories, one for `skills.anthropic` and one for `skills.custom`. Since `skills` is read-only in this data source, he records it as something Terraform reports about the agent. The values he can set on the data source are `agent_id`, which is required, and the optional `betas` and `version`.